A long research task built on Anthropic-run tools like web search may come back before Claude has finished. The cause is a cap: the loop in which the Claude API executes server tools allows only a limited number of iterations. If Claude is still searching or running code when the cap is hit, the turn is suspended with work outstanding. The application detects this by checking the response's `stop_reason` field, which holds `"pause_turn"` where it would otherwise have held `"end_turn"`.